Champions starting to build their own skills is, in Anthropic's legal adoption roadmap, a strong signal that a Claude pilot is working. The roadmap illustrates this with a privacy counsel who has been running a DPIA (data protection impact assessment) workflow by hand. She turns it into a skill, an encoded workflow for Claude, with the firm's template and approval flow embedded. The rest of the legal team can begin using that skill immediately.